`authentication_error` with status `401` is what comes back when Workload Identity Federation fails to exchange an Idira Secure Workload Access JWT-SVID (the workload's short-lived identity JWT) for an Anthropic access token. To learn why, open the Authentication events tab in the Claude Console, which shows the reason for the failed exchange. Reasons include `jwt_issuer_mismatch`, `jwt_kid_not_in_jwks`, `match_subject_prefix` and `jwt_lifetime_too_long`, and each has a fix of its own.